**How do I revoke a tool between turns without editing `tools`?**

Use the Claude API's mid-conversation tool changes beta, with the header `inline-tools-2026-09-15` or `mid-conversation-tool-changes-2026-07-01` (the only option on Bedrock Mantle and Vertex), on a supported model such as Claude Sonnet 5.6. Append a system message containing a `tool_removal` block to `messages[]`. This Python example removes `get_weather`:

```python
{"role": "system", "content": [
    {"type": "tool_removal", "tool": {"type": "tool_reference", "name": "get_weather"}},
]}
```

The `tool_reference` names the tool being removed. Placement is restricted: the removal message must come immediately before an assistant message, or be the last entry in `messages`. Leaving `tools` untouched keeps the cached prompt prefix valid.